**Decision guide: should our organization enable the model router in unified Claude?**

The model router, shown as Auto in the model picker, selects a model and effort level for each chat. Work through these questions before enabling it.

**Can we get it?** It is a beta for Enterprise plan organizations, inside the new unified Claude experience only; Claude Code and the separate chat and Cowork products are excluded. Organizations with zero data retention, a HIPAA-ready configuration, or customer-managed encryption keys are among those that can't use it.

**Will our access limits hold?** Not for three models. Turning on "Auto model for unified Chat and Cowork" opens Haiku 5.5, Sonnet 5.5, and Opus 5.5 to the members in scope and overrides model and effort entitlements on them in unified Claude. Other models and Claude Code keep theirs. The scope is either "Default for whole organization" or "Default for specific roles."

**Will it cost more?** The router has no fee; each chat is billed at the normal price of the chosen model. Overall it is roughly cost neutral, with variation by organization. In Anthropic's testing, total spend across organizations came out about even, but those that defaulted to or tended to select less intelligent models tended to pay slightly more. Expect increases where Auto picks larger models than usual and savings where it picks smaller ones.

**What is kept?** Anthropic retains each routing request and its answer for 28 days, even if the chat is deleted or your retention period is shorter. It keeps them longer when they are flagged for safety, under a legal hold, or when your agreement with Anthropic sets a longer period. The terms covering your chats apply, and data exports don't currently include these requests.